Crop reports at a farming cooperative are compiled overnight by an agent whose server the cooperative operates itself, with model calls going to Claude through Microsoft Foundry. The developer knows that the cooperative's ordinary chat calls have Anthropic's no-retention arrangement and wonders whether the agent's calls need one of their own.

The setup is self-hosted Claude Managed Agents, and the arrangement is legacy zero data retention (Legacy ZDR). The answer turns on one thing: the Azure subscription that holds the Foundry resource. If Legacy ZDR is enabled for that subscription, it covers the server's model calls in the same way as other Foundry calls.

The developer therefore confirms which subscription holds the resource the agent calls. Legacy ZDR is off unless Anthropic has enabled it there, and enablement on another subscription doesn't carry over.